Open time slots on an escape-room company's booking page appear only after scripts run, and seeing Saturday means choosing a date and pressing a button. A team-outing planner passes the link to Claude and gets no slots back.

Claude Platform's web fetch tool, which retrieves webpages and PDFs on the server side, currently does not support websites dynamically rendered with JavaScript. A page that needs a real browser, for JavaScript rendering, clicking or filling forms, calls for the browser use tool.

The two tools divide the work differently. With web fetch, the API does the retrieval during the request. Browser use is a client tool, so the planner's own application drives the browser and returns page text or screenshots to Claude as tool results. The developer can keep web fetch for the company's static price list PDF and use browser use for the booking calendar.